**You have a new token from the Console: two commands remain**

A freshly issued token does nothing for the cluster until it is delivered there. For a manually provisioned MCP tunnel under Anthropic's Helm chart (Claude Platform research preview), the previous token is invalid from the moment of rotation, which makes speed important. First overwrite the stored value:

```bash
kubectl -n mcp-tunnel create secret generic mcp-tunnel-token \
  --from-literal=tunnel-token='eyJ...' --dry-run=client -o yaml | kubectl apply -f -
```

Then roll the pods so they use it:

```bash
kubectl -n mcp-tunnel rollout restart deploy/mcp-tunnel
```

The objects touched are the `mcp-tunnel-token` Secret and the `mcp-tunnel` Deployment.